**The `_not_found_error` types in `anthropic_beta_deployments`**

`_not_found_error` ends the names of five read-only error attributes in the Anthropic Terraform provider's `anthropic_beta_deployments` data source; the provider is in public beta. Their parent is `items.paused_reason.error.error`, which holds the failed run's error for a paused deployment and lists 14 error types in total. The five with this suffix are:

```
items.paused_reason.error.error
  environment_not_found_error
  file_not_found_error
  session_resource_not_found_error
  skill_not_found_error
  vault_not_found_error
```